A developer whose company has zero data retention for Claude Code wants to sketch a system design on a shared board with Claude. She can't find the option in Claude Code and asks her administrator where it is.

The feature is Claude Whiteboards, which is in beta and has data control limits at launch. In organizations with zero data retention for Claude Code, it isn't available in Claude Code. It is available in chat and Cowork, so she can start a board there. The administrator should also tell her that Claude Whiteboards isn't covered by zero data retention.

A stricter limit applies elsewhere: at launch, Claude Whiteboards isn't available to organizations with HIPAA-ready configurations. Where it is offered on an Enterprise plan, it is off by default until it's turned on in Organization settings > Artifacts.